**Q: Any survey data on SuperLawyer's time and cost savings?**

There is, in Anthropic's case study on Law&Company, the South Korean company behind the Claude-powered legal assistant SuperLawyer. On time, 92.5% of users said they saved some, and 46.8% saved over 30 minutes per hour of work. On money, 70% reported cost savings, and 30% noted a "meaningful reduction in costs." Time savings were therefore reported more widely than cost savings. All four percentages are survey results from SuperLawyer users.